**A service my Claude Managed Agents agent calls expects its key in the request body, not a header. Can a vault credential handle that?**

It can. Environment variable credentials in Claude Managed Agents vaults have an `injection_location` setting, added June 30, 2026. The credential's value is substituted into the agent's outbound request at egress, meaning as the request leaves, and `injection_location` decides where that substitution happens. The choices are the request headers, the request body, or both. For your service, choose the body. A service that reads its key from a header would use header substitution, and one that wants the value in both places can have both.